Consider a Claude API configuration (a combination of model, effort and thinking) whose cost per task is within the noise of the limit and whose quality estimate is within the noise of the bar. The cost question is settled at once, since that cost counts as inside the limit. The quality question stays open for another pass over the tasks and ends as "undecided" if the estimate is still inside the noise. Rules 2 and 3 of a measured latency search produce this asymmetry.